A junior analyst at a small advisory firm has been asked to build a forecast in which profit, cash and the company's financial position all agree. She wants a fixed layout so that she doesn't have to invent the row order herself.

Anthropic's GitHub repository anthropics/financial-services has one. Its model-builder agent plugin includes the 3-statement-model skill, whose formula reference, `references/formulas.md`, lays out standard structures for the balance sheet, the cash flow statement and the income statement. Many lines name the schedule or statement they come from, such as working capital, debt or retained earnings. A set of check formulas then ties the three statements and their supporting schedules together; most must equal 0, and some must be TRUE. The file says to use its formulas unless the user specifies otherwise, and the repository's README says that its agents draft work for review by a qualified professional.